"If an agent can push commits to our pull requests, what stops it from signing off on its own work and shipping it?" asks Helen, a release manager at a logistics company, when her team proposes automated fixes for failing checks.

The agent in question is PR Steward, part of Claude Ship and in public beta on Team and Enterprise plans. It works on failing checks, merge conflicts, and review comments, then pushes commits with its fixes. It is designed not to approve or merge pull requests.

For an enforced gate, Helen should use branch protection in GitHub to require the approvals she wants before anything merges. With that rule in place, PR Steward does the repair work while her organization's settings and GitHub branch rules determine what merges.